**The `QualityMonitor` class in the Zoom plugin's Windows Meeting SDK guide**

The Zoom plugin for Claude, kept at `partner-built/zoom-plugin` in the anthropics/knowledge-work-plugins repository, helps with planning, building and debugging Zoom integrations. Among its reference files is a guide to service quality monitoring with the Windows Meeting SDK. Service quality monitoring means watching video, audio and screen sharing quality during a meeting in order to detect network issues. The guide says that it is based on Zoom Windows Meeting SDK v6.7.2.26830.

Its complete example is a C++ class named `QualityMonitor`. The class derives from the `IMeetingServiceEvent` interface. Its constructor accepts an `IMeetingService*`, the meeting service object on which quality queries are made, and saves that pointer in the private member `m_meetingService`:

```cpp
class QualityMonitor : public IMeetingServiceEvent {
public:
    QualityMonitor(IMeetingService* meetingService) 
        : m_meetingService(meetingService) {}
    // ...
private:
    IMeetingService* m_meetingService;
    // ... implement other required IMeetingServiceEvent methods
};
```

The closing comment marks work left to the developer, who has to supply the remaining required `IMeetingServiceEvent` methods.

Two ways of monitoring are joined in this one class. The first works on demand: a public method, `CheckQuality()`, queries connection quality through `m_meetingService` whenever the application calls it. The second works in real time: the class overrides `onUserNetworkStatusChanged`, a callback belonging to `IMeetingServiceEvent` that delivers quality updates. The stored pointer therefore serves the queries, and the inheritance serves the callback.